**Our ops team wants to see Claude requests in their monitoring dashboard. Are logs my only option?**

*I'm the app developer, working in TypeScript with `@anthropic-ai/sdk`. They asked for per-request visibility and I assumed that meant parsing log lines.*

Use OpenTelemetry tracing instead. The Anthropic TypeScript SDK emits a span, which is OpenTelemetry's record of one operation, for each request that it sends. The condition is that your application registers an OpenTelemetry tracer provider. With the provider in place, you send those spans on to your team's observability platform.

Parsing logs would be a weak foundation for a dashboard. The SDK's log messages are intended for debugging only, and their format and content may change between releases.